**No trust question, or unhelpful home-directory advice, from Remote Control**

If Remote Control server mode refused an untrusted directory without ever asking about trust, even in a real terminal, that matches Claude Code versions before v2.1.284. If it told you to run `claude` in your home directory first to accept the trust dialog, that matches versions before v2.1.214, which showed the generic `Workspace not trusted` text there. Following it couldn't work, since home-directory trust isn't saved. Both behaviors belong to the `claude remote-control` command (alias `claude rc`).